**One build, in order: from GitHub issue to preview URL**

This sequence follows a build through the archived riv2025-long-horizon-coding-agent-demo repository, Anthropic's autonomous coding agent demo for AWS re:Invent 2025. It reflects the Developer Onboarding Guide (ONBOARDING.md), which was generated from the codebase as of `2026-02-25` on branch `main`. The guide says of any mismatch with reality that "the code is ground truth — update this doc."

1. **Approval.** Someone opens a GitHub issue, and it is approved with a 🚀 reaction.
2. **Polling.** The GitHub Actions workflow `issue-poller.yml`, which runs on a cron schedule every 5 minutes, finds the approved issue.
3. **Dispatch.** The poller triggers a second workflow, `agent-builder.yml`.
4. **Invocation.** That workflow uses `invoke_agent.py` to call the Bedrock AgentCore Runtime, the AWS service hosting the agent, in region `us-east-1`.
5. **Agent session.** AgentCore runs an ARM64 Docker container. Execution enters at `bedrock_entrypoint.py` and proceeds to `claude_code.py`, under which sit `security.py`, `git_manager.py` and `github_integration`. The container's image comes from ECR, it draws on Secrets Manager and SSM Parameters, and its logs reach CloudWatch Logs through OTEL/ADOT (OpenTelemetry and the AWS Distro for OpenTelemetry).
6. **Push.** The agent sends its work back to GitHub with a git push to the `agent-runtime` branch.
7. **Deployment.** Two workflows fire on that push. `deploy-preview.yml` publishes the app to S3 and CloudFront, which yields the preview URL. `deploy-infrastructure.yml` runs a CDK deploy and then records `deploy-state` in SSM.

Control therefore begins on GitHub, crosses into AWS for the agent session, and returns to GitHub, whose workflows perform the deployments.